**Q: I uploaded our launch plans to a Project in Claude last week, then started a regular chat and the material wasn't there. I assumed uploads carried over everywhere. What are Projects actually for?**

Projects are bounded: whatever context you upload to a Project exists only in that Project, which is why your regular chat didn't have the launch plans.

A Project is a workspace in Claude where uploaded documents and conversation history stay organized together. It suits work where context accumulates over time, such as a product launch with evolving plans, research that builds on previous findings, or a campaign that unfolds over weeks. To work with your launch plans, continue inside the Project that holds them.